Claude's Microsoft 365 connector works one account at a time. Each person connects their own work or school account, and Claude then acts as that person. The account's existing access is the limit, because Claude can reach or change only what that Microsoft 365 account can already reach or change. Someone who is able to open a project's SharePoint site, for example, can ask Claude to summarize the documents stored in it.